**Q: For Zoom Team Chat API tokens, my understanding is that I have to wait for a call to fail before refreshing. Correct?**

No, waiting for a failure is only one of two options. The partner-built Zoom plugin in Anthropic's knowledge-work-plugins repository has a Team Chat API token management example that offers them as alternatives. The first is to refresh "just-in-time", when an API call fails with token expiry. The second is to refresh proactively when this condition holds:

```
now >= expires_at - 60s
```

Here `expires_at` is the absolute expiry timestamp stored for each user alongside the tokens, so the condition becomes true 60 seconds before that stored time. The just-in-time approach reacts to an expiry error, while the proactive one acts on the clock ahead of expiry. The example states no preference between the two.